On Monday a tenant administrator saved the first-ever setting for the Managers directory group in Claude for Government. By Wednesday, several managers no longer had a value that was locked for Field Staff, another group they belong to.

Managers ranks higher in the group priority order. When a higher-priority group gains configuration for someone, it replaces the lower-priority group that applied before, and that group's settings stop applying to the person, locked ones included. A group lock does not keep anyone on that group's settings.

Three other actions can change which group applies in the same way: removing a group's last setting, changing the priority order, and changing someone's group memberships in the identity provider. The administrator can remove the Managers group's only setting, so that Field Staff applies again, or rank Field Staff higher on the Identity and access page.